**Anrok plugin for Claude**

Anrok is a plugin listed in the Claude marketplace at claude.com/marketplace/plugins/anrok. Its listing sums up the job in one line: "Read and update Anrok tax data". The plugin therefore works in two directions. Claude can look at tax data held in Anrok, such as transactions and filings, and Claude can also change that data, for example by adding a customer. The listing page offers an "Add to Claude" link.